**Plan rules for connected tools in Claude voice mode**

Voice mode (beta) lets a user hold a spoken conversation with Claude on mobile, desktop, or the web, and it treats connected tools exactly as text chat does. Connected tools are services such as Gmail, Google Calendar, Google Docs, and Slack that the user has linked to Claude. They follow the rules of the user's plan: the Free plan allows one connected tool, and paid plans can connect more.